Patterns within conversations with Claude are analyzed by Anthropic's automated AI analysis tool. As a complement to tools like that one, Anthropic built a research survey tool that interviews users in detail, powered by Claude and running on the Claude Free, Pro and Max plans. This interviewing tool is named Anthropic Interviewer.